**"Effective harnesses for long-running agents" and computer use**

"Effective harnesses for long-running agents" is an Anthropic engineering article that details a practice relevant to the Claude API computer use tool. An agent whose work spans multiple sessions should run end-to-end verification as each session opens, and not only after implementation. The reason is coverage: browser-based checks catch regressions left by prior sessions, which code-level review alone misses. The article is at https://www.anthropic.com/engineering/effective-harnesses-for-long-running-agents.